Once Claude has returned its answer to a Claude API request, the effort spent preparing the input can simply disappear. Splitting the prompt into tokens, building an embedding for each token and adding context from surrounding text are all discarded after the response goes out. This is how a typical request behaves when prompt caching, the feature that saves such preprocessing for reuse, is not enabled.